`TraceContextPropagator::getInstance()->inject($headers)` writes the active OpenTelemetry span's trace context into a request's headers. PHP code uses it when calling the Claude API without the Anthropic SDK, whether through raw HTTP or through another client. Sending the request with those headers connects the Claude API spans to your own trace.

```php
use OpenTelemetry\API\Trace\Propagation\TraceContextPropagator;

TraceContextPropagator::getInstance()->inject($headers);
```